Parallel's API rates determine what a signed-in user pays for calls made through Claude with the Parallel Search plugin. Any included usage comes first, and calls beyond it are billed at those rates. This billing rule appears on the plugin's Claude marketplace listing and covers calls made while signed in to Parallel.